A university provost is considering giving an AI assistant to an entire campus. He would like one made for colleges, and he wants to know which institutions adopted it across campus at the start.

Claude for Education is a version of Claude tailored for higher education institutions. It launched with three things: Learning mode, new programs for students, and campus-wide access at three institutions. Those were Northeastern University, the London School of Economics and Political Science, and Champlain College, which gives the provost named peers from the launch. Anthropic presented it in "Introducing Claude for Education." It is distinct from Claude for Teachers, which is the offering for U.S. K-12 schools and districts, so Claude for Education is the one that matches a university.